On a freshly built server, Ingrid's agent can no longer attach receipts to an expense website, although the same code worked on her laptop. The setup script never created `/task/uploads`, and her quick fix was a set of absolute symlinks pointing at another folder.

Both choices break the rules of `BetaLocalFilePolicy`, the upload check that the Anthropic Python SDK ships for the browser toolset (`browser_toolset_20260801`). Its `upload_roots` lists the directories from which `file_upload` may take files:

```py
BetaLocalFilePolicy(upload_roots=["/task/uploads"], download_dir="/task/downloads")
```

Those directories must be created first, because a missing root grants nothing. A file must exist to be uploaded. A symlink below a root must be relative and must stay in that root, which rules out Ingrid's absolute links. She changes the setup script to create `/task/uploads` first and to copy the receipts into it.